Gusto and QuickBooks Payroll both supply the employer tax figure, according to Anthropic's payroll-prep skill, and a run sheet that uses the figure is supposed to say which service provided it. An owner who has connected no payroll provider sees something different. Their total is labeled gross wages only, and in place of a tax amount the sheet prints "not available — no payroll provider connected". Both behaviors are set by the skill's run sheet format in the Small Business plugin.